Having run a subtitle-translation service on Claude Platform, a developer is now deploying a second copy on Claude Models on Google Cloud (Anthropic managed). He reuses his old plan, in which only the encrypted records went to the company's bucket and the readable conversation copies did not.

That plan doesn't carry over. On Claude Models on Google Cloud (Anthropic managed), Enterprise Frontier Safeguards (EFS, in beta) requires customer-owned storage, a bucket in your own cloud account, for all of the following:

- Sealed Safety Data, the prompts, responses, and model reasoning encrypted in Anthropic's format
- Transcripts, the readable copies of a prompt and response
- Safety Cases, which the team reviews

His earlier setup worked because Claude Platform makes the bucket optional for Transcripts and Safety Cases. For the new deployment, he plans on the bucket receiving those as well.